**Q: I maintain our quoting setup and I'm curious about versioning. If `quote-build` in the claude-for-manufacturing plugin receives a supplier bid record written under an older contract version, how does it read it?**

It reads the fields it knows and treats everything else as absent. That is the rule the supplier-bid contract sets for `quote-build` when a record's `contract_version` is older, and it follows the README that governs all of the plugin's handoff contracts. `contract_version` is a required integer on both record types, the supplier bid and the selection record, and the contract stands at version 1:

```yaml
contract_version: 1
```

Elsewhere in the same contract, an unsupplied field is never filled with zero or a default.